Even with `aws-external-anthropic:Create*`, `Delete*` and `Archive*` all denied, a principal on Claude Platform on AWS may still be allowed to write to an existing session. It can send events (`POST /v1/sessions/{id}/events`), update the session (`POST /v1/sessions/{id}`), add, change or delete session resources, and archive a thread (`POST /v1/sessions/{id}/threads/{id}/archive`). Those three wildcards miss these routes because AWS IAM maps each of them to `UpdateSession`.